To look at a file that Claude mentions without leaving the conversation, a Claude Code user can click its path in a reply or a tool row, and the file appears next to the chat at the named line. A window narrower than 110 columns doesn't qualify, and neither does a session inside VS Code, out of fullscreen, or outside a git repository. Claude Code 2.1.335, released December 3, 2026, introduced this under the name click to view.